**Live output and a complete message from the same agent turn**

A terminal assistant written in Python may want to react to events while Claude is still generating, yet also log each finished turn in full. The Claude API's beta tool runner covers both needs. In streaming mode every pass through the runner produces a per-turn stream of events, and that stream's `get_final_message()` method assembles the turn into one message. The switch that enables this mode is the argument `stream=True`.

```python
for turn in client.beta.messages.tool_runner(
    model="claude-opus-5-6", max_tokens=64000,
    tools=tools, messages=messages, stream=True,
):
    for event in turn:
        handle(event)  # your own function
    log(turn.get_final_message())
```